A hotel housekeeping app has a dozen tools related to weather, from pool covers to terrace closures. Reviewing transcripts, the developer notices that some of Claude's lookups bring back five tools while others bring back more, and she suspects a bug.

The tool search tool on the Claude API, used here with `claude-opus-5-6`, returns up to 5 matching tools by default. Claude can change that cap by adding an optional `limit` to the `input` of its search call. The value is an integer from 1 to 10,000. It is visible in the `server_tool_use` block, which records the search:

```json
{
  "type": "server_tool_use",
  "id": "srvtoolu_01ABC123",
  "name": "tool_search_tool_regex",
  "input": { "pattern": "weather", "limit": 10 }
}
```

This regex search returns 10 tools at most, and fewer if fewer match. Her differing counts can be compared against the `limit` in each call.